Section 11 of the GNU General Public License v3.0 contains an automatic-extension rule for patent licenses, which there means express agreements or commitments not to enforce a patent. It applies when a party, in connection with a single transaction or arrangement, conveys a covered work or procures its conveyance and grants some recipients a patent license to use, propagate, modify or convey a specific copy. That license is then automatically extended to all recipients of the covered work and of works based on it. The anthropics/skills repository reproduces this in THIRD_PARTY_NOTICES.md for FFmpeg 7.0.2.